# A stricter rule for overwrites that can't be written

A vineyard's manager asks for new files to pass freely while any upload that overwrites an existing harvest plan gets blocked. The developer searches the request for an overwrite flag and finds none.

The request is an Inference hooks file frame, sent to a Claude Enterprise organization's AI security server when file checks (beta) cover an upload. Nothing in the frame tells a replacement from a new upload. When an upload replaces a stored file, `file_name` is the stored file's name, while the rest of `file` (`media_type`, `size_bytes`, `sensitivity_labels` and `content`) describes the new file.

So a frame named `harvest-plan.xlsx` might be a first upload or a replacement with quite different contents. The workable rule judges the incoming file, for example by its labels or bytes, and gives the same verdict in either case.